**`session_name` in the Claude Code status line JSON**

`session_name` carries the name of the session to a Claude Code status line script, but it is an optional field. It appears when a custom name has been set with the `--name` flag or the `/rename` command, or once an AI-generated session title exists; the custom name is used when there is one. The default display name, for example `my-app-3f`, never fills this field.

```bash
jq -r '.session_name // empty'
```